# Questions and answers: what lasts in Claude Code's plugin storage

All paths below are relative to the plugins root of Claude Code, which is `~/.claude/plugins` unless `CLAUDE_CODE_PLUGIN_CACHE_DIR` names another directory.

**My plugin saves state. Which variable should it write under?**
Use `${CLAUDE_PLUGIN_DATA}`. It resolves to `data/<plugin-id>/`, the plugin's persistent directory, which Claude Code creates on first use and carries through updates.

**Why not `${CLAUDE_PLUGIN_ROOT}`?**
For an installed marketplace plugin, that variable points at `cache/<marketplace>/<plugin>/<version>/`, where the middle segment is the marketplace entry name and the last is the resolved version. Each version has a separate directory, so an update gives the variable a new path. A relative-path plugin in a marketplace added from a local path is different: it loads in place, and its hook processes and MCP and LSP servers get a `CLAUDE_PLUGIN_ROOT` pointing at the source directory.

**Does the data directory survive an uninstall?**
Not by default, if the installation you remove is the plugin's last one; Claude Code deletes the directory then. There are cases where it stays, and passing `--keep-data` to plugin uninstall is one.

**Can Claude Code change my install records, and is there a copy?**
It can drop install records that no version of Claude Code is able to use, and it can rebuild `installed_plugins.json`, the record of installs, when the file is unreadable. Beforehand it keeps dated copies with these names:

```text
installed_plugins.set-aside.<date>.<hash>.json
installed_plugins.unreadable.<date>.<hash>.kept
```

**Are those copies permanent?**
No. The `cleanupPeriodDays` schedule determines when they age out.